The Zoom plugin's team-chat skill has a production checklist, titled "Quick Prod Checklist", with two items about routing. One is to confirm that the current UI routes are `/team-chat/user-demo` and `/team-chat/bot-demo`. The other is to confirm that the reverse proxy forwards `/team-chat/api/*` correctly. The checklist belongs to the skill's deployment troubleshooting guide for Zoom Team Chat integrations, in the partner-built Zoom plugin in Anthropic's knowledge-work-plugins repository.